**Two things called "citations" in my request. Which one do I delete?** I'm new to this codebase. It sends search results to Claude, and the 400 started with API version `2026-10-21`.

Keep the setting and delete the array. The setting looks like this, sits on a document or search result, and still works in Claude API version `2026-10-21`:

```json
"citations": {"enabled": true}
```

The thing to remove is a non-empty `citations` array on a `text` block in a `user` message, which now returns a 400 error. That rule reaches `text` blocks inside `search_result` blocks, so check those in your search results as well as the top-level content. Citation arrays on `text` blocks in `assistant` messages, such as Claude's earlier replies, can stay.